A leader who wants AI to transform an organization has three things to work on: what people believe about AI, how well they can complete complex tasks with it, and which models and features they can use. These levers are called mindsets, skills and access, and they operate together as a single system. The framework that groups them this way comes from Claude Academy's tutorial "Building AI-fluent organizations."